**Who chooses the breakpoint? Two ways to enable Claude prompt caching**

A cache breakpoint is the position in a prompt up to which the Claude Messages API caches content for reuse by later requests. Either the system picks that position or the developer does, and this choice separates the two forms of prompt caching.

Under *automatic caching*, the request body carries one `cache_control` field at its top level, and the system attaches the breakpoint to the last cacheable block:

```json
{ "cache_control": { "type": "ephemeral" } }
```

Under *explicit cache breakpoints*, the developer writes `cache_control` directly on individual content blocks. The extra work buys control. A prompt might hold instructions revised once a month, a product catalog refreshed each morning and a conversation that changes every turn; sections that change at different frequencies like these suit block-level markers, as does any case that needs fine-grained say over exactly what is cached.

The model does not decide between the two forms, since every active Claude model supports both. The platform can decide. Automatic caching works everywhere except Amazon Bedrock (`bedrock-runtime`), which answers a top-level `cache_control` field with a 400 error. Explicit breakpoints are the way to cache there.

Beneath the surface, the two forms run on the same caching infrastructure, so automatic caching loosens no rule. Minimum token thresholds still apply. Context ordering requirements are unchanged, with the cached prefix covering `tools`, then `system`, then `messages`. The search for an earlier cache entry is still bounded by the 20-block lookback window, meaning the system checks at most 20 positions per breakpoint. Pricing is identical too: a token written to or read from the cache costs the same whether the system or the developer placed the breakpoint.